A bearer token, a Google access token for the `google_cloud` platform, or an API key for the `aws` platform can each be handed to the Anthropic Terraform provider through the same sensitive argument. That argument can't be combined with `api_key` or `profile`, and the `bedrock` platform doesn't offer it. On the `anthropic` platform, its value may come from `ANTHROPIC_AUTH_TOKEN` instead. Its name is `auth_token`.